# Design note: spend control on our Claude apps gateway

**Goal.** Cap each developer's spend and meter it at our contracted rates, using `gateway.yaml`, the Claude apps gateway's configuration file.

**Decision 1: add an `admin` block.** Its presence turns on two things: the `/v1/organizations/spend_limits` endpoint, which mirrors the Anthropic Admin API, and per-developer spend enforcement on `/v1/messages`. Without the block both are off. No caps appear in the YAML, because they are set through the admin API.

```yaml
admin:
  write_keys:
    - { id: terraform, key: "${GATEWAY_ADMIN_WRITE_KEY_TF}" }
  read_keys:
    - { id: reporting, key: "${GATEWAY_ADMIN_READ_KEY}" }
  admin_groups: [platform-finops]
  blocked_message: request an increase at https://go.example.com/claude-limits
```

**Decision 2: add a `pricing` block.** It replaces USD list price in the spend meter with contracted rates, through a `multiplier` and `overrides` entries. The figures below are placeholders and not real contract prices.

```yaml
pricing:
  multiplier: 0.85
  overrides:
    - { upstream: anthropic, model: claude-sonnet-4-6, input: 3.30, output: 16.50, cache_read: 0.33, cache_write: 4.125 }
```

**Dependency.** `pricing` needs either `admin:` or a `managed:` policy. We have both. When `managed:` is present, the gateway also sends these rates to signed-in clients.

**Related control.** Policies under `managed.policies` pair a `match`, such as `{ groups: [contractors] }` or the catch-all `{}`, with a `cli` block containing keys like `availableModels`, `permissions` and `env`. We use `availableModels` to decide which models a group gets. For tools we write `deny` rules, since `permissions.allow` auto-approves its tools and leaves the others unblocked.